**Review comments on a draft rubric for a Claude research assistant**

A rubric is the list of criteria that a judge model reads when it grades an app's output. This draft was submitted for an eval of a research assistant built on the Claude API:

```text
1. The answer does not cite Wikipedia.
2. The answer avoids low-quality references.
3. The answer is under 200 words (pass/fail).
4. The answer says that our orders API returns field X.
```

**Line 1.** This hard-codes one domain. The app's owner said "it shouldn't cite Wikipedia", but the principle behind the remark is broader. Rewrite it as "cites credible sources".

**Line 2.** Once line 1 is generalized, both lines score the same underlying thing, so source quality would count twice. Merge them.

**Line 3.** The owner's actual wish was "shorter is better, but not at the cost of completeness". That is a tradeoff, and a binary grade throws away its shape. Report a continuous measure instead. A 200-word threshold can still be applied to that measure later if anyone wants it.

**Line 4.** Has anyone confirmed this? It asserts a checkable fact, and rubric text can be hallucinated just like any other generated text. Check the claim against the docs or the code before baking it in.

**General comment.** The draft shows only what made the cut. Add the criteria that were considered and left out, each with one line giving the reason. The owner can then pull one back in and does not have to wonder whether it was ever thought of.